A teammate's screenshot shows the Claude Code panel in VS Code looking different from Sofia's, and Sofia, a front-end developer, wants to try that design herself. She finds the relevant option and changes it, but the panel stays exactly as it was.

The option is `claudeCode.newLook`, a VS Code setting added in Claude Code 2.1.333 to try a new look for the panel. It does not take effect the moment it is changed; it applies after a reload. Sofia's panel hadn't changed because she had not yet reloaded. The full sequence is to have version 2.1.333 or later, turn on `claudeCode.newLook` in VS Code's settings, and then reload so that the panel picks up the new look.